**Corrected the app, yet no review begins**

Imagine a team that learns its Linked billing app wasn't approved, updates the homepage, saves, and waits for Anthropic to look again. That wait leads nowhere, because changes made after a rejection don't start a review, and the team also has no way to republish on its own. The step that asks for a new review is a message to Anthropic support. This is how the **Not approved** status behaves in the Claude Platform OAuth beta.